The donor thank-you letters of an animal shelter come from a Ruby app whose Claude calls cross a proxy that reads only `x-api-key`. The developer's first draft stamps the key onto every outgoing request without checking anything.

The Anthropic Ruby SDK for API version `2026-10-21` sends the key as `Authorization: Bearer <key>`. A middleware, a lambda that receives the request and the next step, moves it back, with a guard in front:

```ruby
send_x_api_key = lambda do |req, nxt|
  next nxt.call(req) unless req.headers["authorization"] == "Bearer #{api_key}"
  nxt.call(req.with(headers: {**req.headers.except("authorization"), "x-api-key" => api_key}))
end

client = Anthropic::Client.new(api_key: api_key, middleware: send_x_api_key)
```

The guard is what the draft lacked. It passes along untouched any request that doesn't carry the key, such as one redirected to another origin. `Anthropic::AWSClient` has no `middleware:` argument, so there the lambda goes with each request as `request_options: {middleware: send_x_api_key}`.